Kris Efland, Deepgram's VP of Engineering, explained the company's move to AI-native engineering in terms of competition. He said that competitors, and startups Deepgram had not yet heard of, were building AI-native, and that the cost of code generation was approaching zero. "If we don't ship it, someone else does, and customers follow whoever ships," Efland said. Deepgram's engineering surface spans inference, APIs, SDKs, billing, integrations, infrastructure and apps, and traditional workflows could not cover it fast enough.